The README of claude-tag-oncall, an oncall plugin for @Claude in Slack, singles out one kind of connection above the others. It calls a monitoring connector (a connection to a metrics or monitoring tool such as Datadog or Grafana) "extremely important, not a nice-to-have". The stated reason is that with no connector there is no live metric access at all. An investigation then reads the alert's text instead of the signal itself, and it cannot establish onset, magnitude or scope.